**We already run a Claude apps gateway for Claude Code. Do we need a second one for Claude Desktop?**

No. One Claude apps gateway can serve both Claude Code and Claude Desktop. In Claude Desktop's managed configuration, set `bootstrapUrl` to the gateway's public URL (the `listen.public_url` value in `gateway.yaml`) followed by `/user/bootstrap`:

```
<listen.public_url>/user/bootstrap
```

Claude Desktop works out the OAuth issuer from that address, takes the user through the same device-code sign-in against your gateway, and reads its configuration from the response. The gateway server needs Claude Code v2.1.203 or later, and the policy that matches the user must contain a `desktop` key. Without that key, the endpoint answers 404.